**We replace our GitHub tokens on a schedule. Does every replacement mean tearing down the Claude Managed Agents sessions that have those repos mounted?**

The sessions can stay. On an existing Claude Managed Agents session (beta), you rotate a mounted repository's authorization token by updating its resource, which is the session's record of that mount. The update identifies the resource by its `id`, spelled `ID` in C# and Go.

You can get that `id` from either of two places. The response from session creation includes it, so your rotation job can store it up front. `GET /v1/sessions/{session_id}/resources` also returns it, which suits a job that knows only the session ID. A new session is needed when you want different repositories mounted, and a token change doesn't require one.